# Decision Guide: Four Design Choices for a Node/TypeScript MCP Server

These recommendations come from the Node/TypeScript guide in the mcp-builder skill of Anthropic's anthropics/skills repository. It covers v1 of the MCP TypeScript SDK (`@modelcontextprotocol/sdk`), for projects that already depend on v1.

**Should this capability be a resource or a tool?** A resource exposes data at a URI. Choose one when the data is relatively static or template-based and the parameters are simple enough to sit in a URI. Choose a tool when the operation has side effects, involves a complex workflow, or needs validation and business logic.

**What should a tool cover?** The guide's strategic design checklist asks for tools that enable complete workflows rather than merely wrapping API endpoints, with names that reflect natural task subdivisions. Responses should be formatted to use an agent's context efficiently, identifiers should be human-readable where appropriate, and error messages should steer agents toward correct usage.

**Which transport fits?** The SDK has two main options. Streamable HTTP is the recommendation for remote servers, meaning web services, remote access and multiple clients. The stdio transport serves local integrations such as command-line tools, local development and subprocess integration.

**When should clients be notified?** A notification tells clients that server state has changed. The guide advises sending them sparingly, only when the server's capabilities genuinely change, and shows one method for a changed tools list and another for changed resources:

```typescript
server.notification({
  method: "notifications/tools/list_changed"
});

server.notification({
  method: "notifications/resources/list_changed"
});
```